**`TODO(workshop-N)` stubs in the Research Desk workshop**

`TODO(workshop-N)` is the numbered marker for code that participants write themselves in Anthropic's Research Desk workshop for Claude Managed Agents (anthropics/cwc-workshops). The comment on each stub spells out the exact shape to write. The workshop is divided into acts, and each act begins by filling in the stubs it needs and then running the result. Finished versions of the stubbed files are in `solutions/`, to compare against or copy over the matching file. In Claude Code, typing this command starts a bundled coach that makes or guides each change and explains it:

```
/workshop
```